**Diagnosing a 400 that appeared with the new model name**

Every call began failing with status 400 on the day a summarizer was pointed at Claude Opus 5.6, although its prompts were untouched. If the Claude API request still contains the Python argument below, the failure is the expected result:

```python
thinking={"type": "enabled", "budget_tokens": 10000},
```

This line asks for extended thinking, and no Claude 4.7 or later model accepts the `"enabled"` type. The cure is to switch modes. Replace the argument with `thinking={"type": "adaptive"}`, which selects adaptive thinking, and leave `budget_tokens` out.